A field sales manager at a large equipment distributor asks Claude about the area around a customer's warehouse and never sees a map. He has been copying addresses into a separate browser tab instead. His company uses Claude on an Enterprise plan, and he files a ticket with IT asking whether something is broken.

Nothing is broken. On Claude Enterprise plans, maps and image search results are off by default. The person who can change that is an Owner or Primary Owner of the organization, who enables them in Organization settings > Capabilities. Before doing so, the Owner should be aware that once these features are active, some data is shared with third-party services, namely Google for maps and Bing for image results. On Team plans the same features are already on by default.